“You have view-only access here” in Claude Platform's Verification Portal means that the page gives you no **Link account** button. To get a cloud account linked, ask a person who is an admin of all the organizations linked to yours in the portal, or contact Anthropic support. Avoid switching to a different organization just to see the button, since you can't move the link once it's made.